A surf school in San Diego wants an agent to write up lesson conditions at 6:30 every weekday morning. The developer's first draft reads `6 30 * * 1-5` with "Pacific time" as the zone, and both parts need fixing.

A scheduled deployment in Claude Managed Agents (beta header `managed-agents-2026-04-01`, set automatically by the SDK) starts an agent session on a cron schedule. Its `expression` is standard POSIX cron with five fields in this order: `minute hour day-of-month month day-of-week`. The minute comes first, so 6:30 is written `30 6`. The `timezone` is an IANA identifier such as `"America/Los_Angeles"` or `"America/New_York"`.

The `schedule` argument for `client.beta.deployments.create` in the Python SDK becomes:

```python
schedule={
    "type": "cron",
    "expression": "30 6 * * 1-5",
    "timezone": "America/Los_Angeles",
}
```

The response's `schedule.upcoming_runs_at` lists the next fire times, which confirms that the expression parsed as intended.